**My SDK tool span showed up as a root with no parent. Why?**

An OpenTelemetry tool span from the Anthropic SDK takes as its parent whatever span is current in your application at the moment the tool starts. When nothing is current, the span has no parent, which explains what you saw. Inside the Messages tool runner, the current span is `anthropic.messages.tool_runner`, so tool spans nest under it. Looking downward, the children of an SDK tool span are the spans that the tool's own code starts, so any instrumentation inside your tool appears beneath it.